# Troubleshooting: the Bedrock client targets the wrong AWS region

**Situation.** An application calls Claude on Amazon Bedrock (`bedrock-runtime`) with a regional (CRIS) model ID, such as `us.anthropic.claude-opus-4-6-v1` for Claude Opus 4.6. Regional endpoints route within one geography, and the request must reach an AWS region that the prefix covers. Where the region comes from depends on the tool.

**Ruby.** Calling `Anthropic::BedrockClient.new` without arguments takes the region from `AWS_REGION`. Inspect that variable, or state the region in code:

```ruby
require "anthropic"

client = Anthropic::BedrockClient.new(aws_region: "us-west-2")

message = client.messages.create(
  model: "us.anthropic.claude-opus-4-6-v1",
  max_tokens: 256,
  messages: [{role: "user", content: "Hello, world"}]
)
```

**C#.** Default credentials also read `AWS_REGION`, so set it to `us-west-2` for this example. The credentials helper can return null, which the `?? throw` guard turns into a clear exception:

```csharp
using Anthropic.Bedrock;
using Anthropic.Models.Messages;

AnthropicBedrockClient client = new(
    await AnthropicBedrockCredentialsHelper.FromEnv()
    ?? throw new InvalidOperationException("AWS credentials not configured.")
);

var response = await client.Messages.Create(new MessageCreateParams
{
    Model = "us.anthropic.claude-opus-4-6-v1",
    MaxTokens = 256,
    Messages = [new() { Role = Role.User, Content = "Hello, world" }],
});
```

**`ant` CLI.** Check `ANTHROPIC_BEDROCK_REGION`, which supplies the region in this Claude Opus 5.6 call:

```bash
ANTHROPIC_BEDROCK_REGION=us-west-2 ant messages create \
  --model us.anthropic.claude-opus-5-6 \
  --max-tokens 1024 \
  --message '{role: user, content: "Hello, world"}'
```

**If the region is correct and a 400 error appears.** Models numbered 4.6 or lower don't support API version `2026-10-21` on Bedrock. The latest SDK sends it by default, so pin an SDK release from before that change.